**Q: Typed my email into Claude's login page. What message should I be looking for in my inbox?**

Look for the subject line "Secure link to log in to Claude.ai." Claude sends that email after you enter your address in the email field on the login screen and click "Continue with email." The message contains a login link, which is what you use to get into your Claude account. If you only typed the address and never clicked "Continue with email," click that button to request the message. This option is offered on claude.ai, in the Claude desktop app, and in the Claude mobile apps, alongside "Continue with Google."